**What the agent needs to build a workbook**

An operations engineer is preparing for a managed-agent deployment in which Claude must turn out Excel models without any Office application running. She asks what mechanism actually creates the file.

According to the xlsx-author skill in the earnings-reviewer plugin of Anthropic's financial-services repository, Claude writes a short Python script and runs it with Bash. The script uses the `openpyxl` library, and the skill's example opens with these imports:

```python
from openpyxl import Workbook
from openpyxl.styles import Font, PatternFill
```

The script fills in sheets, values and formulas, then saves a `.xlsx` file under `./out/`. This route exists because a headless run has no live workbook to edit. If the `mcp__office__excel_*` tools are available, the skill says to use them instead.